**My Claude Code cloud scheduled task ran overnight. Is there one long conversation that keeps growing, and how do I see what it did?**

Runs don't share one conversation: each run gets a new full session. Open the task's detail page, find the **History** list, and click the run you care about. It opens as a session in which you can read what Claude did, review the changes, and create a pull request. You can get to your tasks at claude.ai/code/routines. Cloud scheduled tasks, which used to be called routines, are in research preview and available on Pro, Max, Ultra, Team, and Enterprise plans.